Mei, a sales rep, wants to change the brief format in a Claude plugin that arrived from her company's admin, but she can't edit it. Last month she adjusted Anthropic's Marketing plugin without trouble, so she suspects a bug.

This is the intended behavior, because editing rights depend on where a plugin came from. A plugin, meaning a role's skills and connectors in one package, can come from three places:

- Anthropic's pre-built set, which Mei can edit.
- Plugins she adds or builds, which she can also edit.
- Plugins her organization provisions, which she can't edit when the organization manages them.

A plugin that a teammate shared with her can't be edited by her either. For a pre-built plugin or one of her own, Mei opens her plugins, selects it, and chooses Edit with Claude from its menu.